A contracts administrator at a construction firm keeps years of signed agreements in an online file service. He asks whether the legal team's new plugin comes prepared for that service or whether he has to connect it separately.

The Legal Productivity Plugin in Anthropic's knowledge-work-plugins repository handles this under `~~cloud storage`, a placeholder for whatever storage tool the user connects. Two MCP servers are included for the category: Box and Egnyte. Dropbox, SharePoint and Google Drive are listed as other options. If the firm's agreements live in Box or Egnyte, they match an included server. If they live in one of the other three, he connects an MCP server for that provider. The plugin's workflows name the category rather than a product, so any storage provider with an MCP server works.